**Listing the projects of particular organizations**

Narrowing a project listing to chosen organizations in Anthropic's Compliance API takes two steps. First, enumerate the organization IDs by calling `GET /v1/compliance/organizations`. Then pass the ones you want, written either as `org_...` IDs or as organization UUIDs, when you call `GET /v1/compliance/apps/projects` (List projects). They belong in the optional array parameter named `organization_ids[]`.